Marcus looks after the workstations at a small web agency and likes them tidy. He wrote a weekly script that deletes old Claude Code session files from each machine, and it needs fixing more often than he would like.

Claude Code has a setting for this. `cleanupPeriodDays` sets the retention period for local session data, meaning transcripts and other application files. The default is 30 days. To keep one week instead, Marcus uses the value `7`:

```json
{
  "cleanupPeriodDays": 7
}
```

Placed in managed settings, the organization-wide tier that user and project settings cannot override, the value applies to every developer. On Claude Enterprise, an Owner or Primary Owner can define it in the admin console under Organization settings, Claude Code, Managed settings. Alternatively, IT can push it to devices in a `managed-settings.json` file.